While building a tool that writes product descriptions for a furniture shop, a Python developer finds a Claude API code sample she likes. It creates the Claude API client and reads an API key, but her access runs through Google Cloud and she has no key.

Claude Models on Google Cloud (Anthropic managed) runs such samples after two replacements: the import and the client constructor. In Python the client is `AnthropicGoogleCloud`, which is in beta and installs with `pip install -U "anthropic[google_cloud]"`. It resolves Google credentials and builds the base URL from the project, location and workspace ID. With setup complete and `ANTHROPIC_GOOGLE_CLOUD_PROJECT` and `ANTHROPIC_GOOGLE_CLOUD_WORKSPACE_ID` exported, this calls Claude Opus 5.6:

```python
from anthropic import AnthropicGoogleCloud

client = AnthropicGoogleCloud()

message = client.messages.create(
    model="claude-opus-5-6",
    max_tokens=1024,
    messages=[{"role": "user", "content": "Hello, Claude"}],
)
print(message)
```

The rest of the sample stays as written.